`SetParams()` and `PushMessages()`, when called from inside the loop of the C# SDK's tool runner, flag the runner's state as modified. The tool runner is a beta helper that runs tools and manages the conversation for Claude API requests. Once state is flagged, the runner skips its auto-append for that turn, which is the step that adds the assistant message and tool results to the history. It also leaves that turn's tool calls unrun. The calling code then has to push the assistant message and a tool result itself. Without them, the conversation makes no forward progress.